One asterisk shows up twice on a listing page in an API marketplace. The developer behind the site stores a single "caveat" string per product, so the page prints the same footnote beside both data handling badges on the Claude listing.

For the Claude Messages API (`/v1/messages`), both badges are earned, because the API is eligible for HIPAA readiness and also eligible for zero data retention. The footnote belongs to only one of them. The zero data retention status reads "Eligible (restrictions apply to Covered Models)", where Covered Models is Anthropic's term for the models subject to those restrictions. The HIPAA status reads simply "Eligible".

The fix is to move the caveat from the product record to the individual badge. The zero data retention badge keeps the Covered Models note, and the HIPAA badge appears without it.